Hearing that her university's Claude Enterprise seats are about to change, a systems engineer starts a long rebuild checklist: record the new organization identifier, set up single sign-on again, verify the domain again, issue fresh keys for an existing Compliance API script, and reassign every admin.

She can delete the list. When Anthropic converts Standard and Premium seats to the usage-based Claude Enterprise seat, it creates no new organization. The organization ID and UUID stay the same, and so do all user accounts and sessions. SSO configuration and domain verification are org-level settings that the change doesn't affect. Compliance API access and existing keys continue to function, because the Compliance API does not reference seat types. Admin roles and permissions remain as they were, along with the feature and capability toggles.